As names for a Claude Code plugin agent, `ag` fails for being too short, `-start` fails for opening with a hyphen, and `my_agent` fails for its underscore. By contrast, `code-reviewer`, `test-gen` and `api-analyzer-v2` all pass. A passing name runs from 3 to 50 characters, is built only from lowercase letters, numbers and hyphens, and has an alphanumeric character at each end. These are the identifier validation rules of the agent-development skill in the plugin-dev toolkit.